Before writing any code, the developer of a costume-rental inventory helper lists two unknowns: which header switches on saved, reusable assistants, and whether the company's AWS setup gives access to them.

The product is Claude Managed Agents, which is in beta under the header value `managed-agents-2026-04-01`. It is offered, as a beta in every case, on four platforms:

- Claude API
- Amazon Bedrock
- Claude Platform on AWS
- Claude Models on Google Cloud (Anthropic managed)

Amazon Bedrock and Claude Platform on AWS are listed separately, so the developer should confirm which one the company uses. The distinction matters because on Amazon Bedrock some aspects of defining an agent, the reusable, versioned configuration, work differently, and the guide Claude Managed Agents for Amazon Bedrock covers that platform.